The `evals/` folder in Yuki's plugin repository already belongs to another testing tool, and she doesn't want two sets of files mixed together.

Claude Code's `claude plugin eval` (v2.1.269 or later) looks in `evals/` by default but can use a different directory. To make every run and every collaborator use it, Yuki adds this to `plugin.json`:

```json
"experimental": { "evals": "quality/evals" }
```

For a single run, she passes `--eval-dir` instead, and the flag goes on both commands, the one that writes cases and the one that runs them:

```bash
claude plugin eval init --eval-dir quality/evals
claude plugin eval . --eval-dir quality/evals
```

When the manifest entry and the flag are both set, the flag's directory is used. Cases, results, and `init` output all move to the chosen directory.